**New to this plugin. My understanding is that estate-and-tax-brief only checks the estate plan against the custodian's records. Correct?**

The custodian is only one of the places it looks. The estate-and-tax-brief skill in Anthropic's Claude for Financial Advisors plugin cross-checks the estate plan against account titling and beneficiaries at the custodian, named as Schwab, and also at portfolio and alternatives ("alts") platforms: Orion Connect, Addepar, CAIS and iCapital. Each custodian, portfolio or alts platform that is connected gets its own read. The comparison surfaces three kinds of problem, which are unfunded trusts, titling mismatches and beneficiary gaps, and the brief presents them to the advisor as prioritized flags.